Jurisdiction-scoped research, in which a legal inquiry is confined to a given jurisdiction, is one of two things that a plugin on the Claude marketplace says its server supports. The other is legal questions. The server relies on the legal research capabilities of Legora where they are available, a qualifier that the marketplace listing states explicitly. Its name is the Legora MCP server, and it belongs to the Legora plugin for Claude.